An event-ticketing platform reuses a general JWT validator that ignores the token type and passes any token whose audience list includes the platform somewhere. That is too loose for workload authorization grants from Claude Managed Agents, the short-lived JWTs that identify an agent (beta, available by request).

Two checks tighten it. The `typ` header must be `oauth-wag+jwt`. The `aud` claim must be exactly the platform's own issuer, the URL identifying its authorization server. With an issuer of `https://auth.example.com`, either form passes:

```json
{ "aud": "https://auth.example.com" }
```

```json
{ "aud": ["https://auth.example.com"] }
```

An array holding a second entry fails, because the issuer has to be the sole item. The authorization server runs both checks, along with the other grant checks, before it issues an access token.